Puzzled by which identity his commands run under, a developer of a pub-trivia hosting app keeps activating different `ant` CLI profiles in one terminal. The results of his Claude Platform Admin API calls never change.

Environment variables in that shell are deciding the credential. The SDK's default client and the `ant` CLI follow this order:

1. While `ANTHROPIC_API_KEY` is set, they use that key and not the access token.
2. Once it is unset and `ANTHROPIC_AUTH_TOKEN` is exported, they send that token on every call in the shell, whichever profile is active.

To act with his `org:admin` token, after signing in under the `admin` profile he runs:

```bash
unset ANTHROPIC_API_KEY
export ANTHROPIC_AUTH_TOKEN=$(ant auth print-credentials \
  --profile admin --access-token)
```

To stop sending the token, switching profiles isn't enough. He closes the shell or unsets `ANTHROPIC_AUTH_TOKEN`.